Carrying reasoning forward across the turns of a conversation is possible for a tool-using agent on Claude Platform, and so is reasoning between one tool call and another. Agent work is among the tasks where thinking helps most, since the answer depends on steps. The application has a duty here: inside a tool loop it has to return the thinking blocks from Claude's responses. Outside the loop, returning them is advised because models that keep earlier blocks use that reasoning. To see both behaviors in a small inventory agent, follow Anthropic's example "Build an agent that thinks across tool calls."